# Troubleshooting: agent changes through `applyFlagSettings()`

These entries apply to the TypeScript Agent SDK when a streaming-input session changes the `agent` setting with the `Query` method `applyFlagSettings()`.

## The new agent isn't active right after the call

`agent` applies on the next turn, so the turn in progress is unchanged. The same timing holds for `ultracode`, `permissions` rules, `permissions.additionalDirectories`, `hooks` and `skillOverrides`. `fastMode` is slightly different: it applies by the next turn and can apply earlier when it is being turned off.

## The model and hooks changed along with the agent

This is expected. An agent switch also applies that agent's model override and hooks on the next turn.

## The agent switched but its system prompt didn't

Normally the agent's system prompt arrives on the next turn too. In a session that reuses a recorded system prompt, it applies only once the session is compacted.

## `agent: null` didn't bring back the original agent

```typescript
await q.applyFlagSettings({ agent: null });
```

This call resets session state. Starting with the next turn, the main thread runs with no agent, and neither the `agent` option of `query()` nor an `agent` from a settings file is restored. When the cleared agent had applied its own model, the session returns to the model it resolved at startup.

## It's unclear which value wins against startup settings

Values from `applyFlagSettings()` are written to the flag-settings layer, also called the programmatic options tier, and are merged over whatever the inline `settings` option of `query()` supplied at startup. `effortLevel` is treated differently: the level in the call replaces one set by `--effort` or by settings, even managed settings.